**A month's books on one printable page**

Margins of 0.75 in or more on every side let the month-end overview from Anthropic's small-business plugin print cleanly. It is set in Helvetica or an equivalent sans-serif and needs no logo. Below the business name and month sit Revenue, Gross Margin and Net Income, with the business's own currency code on amounts; Payroll and its run count appear only with a connected payroll connector. A plain-English P&L narrative of 150–250 words follows, then action item counts ("Books are clean — no open items." if all is clear) and "Prepared [Date] · Powered by Claude". This page is the PDF summary in the month-end-prep skill's close packet.